**How to Start a Review with /privilege-log-review**

These steps apply to the privilege-log-review skill in the litigation-legal plugin of Anthropic's claude-for-legal GitHub repository. It is a first-pass tool that settles obvious privilege calls and flags hard ones for an attorney without deciding close questions.

1. **Complete intake for the matter.** The skill has a conflicts gate that cannot be bypassed. It looks for the matter slug, the matter's identifier, in `~/.claude/plugins/config/claude-for-legal/litigation-legal/matters/_log.yaml`. If the matter is absent, it refuses and sends you to intake, which runs the conflicts check and sets up the matter workspace:

```
/litigation-legal:matter-intake
```

2. **Select the matter.** Matter workspaces are enabled by default, so each case gets its own. When they are enabled and no matter is active, you are asked either to say `practice-level` or to run:

```
/litigation-legal:matter-workspace switch <slug>
```

   The active matter's `matter.md` is then loaded. Files from other matters are never read unless `Cross-matter context` is `on`.

3. **Invoke the skill.** Run `/privilege-log-review` with a log file or document set. Requests such as "priv log" or "check privilege on these docs" are also what it is meant for.

4. **Answer the disclosure question.** Claude is told to ask whether any documents were obtained through disclosure or discovery in legal proceedings. If they were, confirm that your use is within those proceedings, that you have permission or consent, or that the documents are now public. An unconfirmed use is flagged as possibly restricted.

5. **Review the flags.** Using the review protocol and log format in `~/.claude/plugins/config/claude-for-legal/litigation-legal/CLAUDE.md`, the skill marks each entry as obviously privileged, obviously not privileged or needing attorney review, and gives reasons for flags. Outputs go to `~/.claude/plugins/config/claude-for-legal/litigation-legal/matters/<matter-slug>/`. An attorney reviews every flag before production, with no exceptions.